A platform team rolling out Claude Code on Google Cloud needs initial settings before it has usage data to guide it. Three examples of such starting points are a spend cap covering the whole organization, a default model, and a model allowlist, each to be tuned later for particular roles and teams once data on usage accumulates. These examples come from the claude.com article of October 27, 2026, titled "Manage costs and demonstrate ROI for Claude Code on Google Cloud."